The remote family of Compliance API sessions, available only to Claude Enterprise organizations, covers conversations with Claude that run in the cloud in Anthropic-managed environments. It includes Cowork sessions that a user starts on claude.ai web or mobile and Claude Tag sessions started in Slack. Claude Tag has a second possible location: its sessions can run on a self-hosted runner pool, and those are still treated as remote. Sessions running on users' machines belong to a separate family, local sessions. Coverage of some products is in beta.